**`usage_EXPERIMENTAL_MAY_CHANGE_DO_NOT_RELY_ON_THIS_API_YET()` (Claude Agent SDK for TypeScript)**

`usage_EXPERIMENTAL_MAY_CHANGE_DO_NOT_RELY_ON_THIS_API_YET()` is an experimental method on `Query` in the Claude Agent SDK for TypeScript. Version 0.3.169 added it. The method returns structured data of three kinds: session cost, plan rate limits and local usage behaviors. Its name states the warning directly: the API may change and should not be relied on yet.